# Worked example: checking an ACME Travel setup

A developer wants to confirm that the ACME Travel demo in Anthropic's anthropics/commerce-agents repository works, and chooses to start each process by hand. After running `npm ci` in `examples/`, she starts the API and both web apps:

```bash
uvicorn travel.api.main:app --app-dir examples --reload --port 8001
(cd examples/travel/storefront-web && npm run dev)     # :3001
(cd examples/travel/merchant-web && npm run dev)       # :3101
```

Before setting any credentials, she browses the catalog in the storefront on port 3001 and looks at the widgets in the merchant portal on port 3101. Neither needs a key. Chat does, so she adds `ANTHROPIC_API_KEY` to the `.env` file at the repository root; setting it in the environment would serve equally well.

Next come the scripted conversations. `scripts/smoke_chat.py --vertical travel` runs the travel README's three storefront turns, which plan a long weekend in Lisbon, compare a refundable alternative, and add the refundable stay. `scripts/smoke_chat.py --vertical travel --merchant` runs the five portal turns, of which the final two come after a staged rate change is approved.

Last, in a fresh portal session, she tries a single prompt from the README: "Take the Baixa guesthouse's base rate down to $89 for the shoulder season." She judges the reply against the README's description of a good answer. Such an answer consults the pricing context and recognizes that $89 is a 29% move, past the per-change limit, so nothing is staged. In its place the answer proposes the lowest base rate within the limit, or $89 as a promotion bound to the dates of the soft weeks.